`modelPicker` controls the list shown by the `/model` picker in Claude Code. With it you choose which models appear, arrange them in your own order, and give them your own labels. The key has a scope of user or managed: it goes in `~/.claude/settings.json` or in the managed settings an organization deploys, and not in a project's `.claude/settings.json` or the local `.claude/settings.local.json`.